The deposition outline template in `/deposition-prep`, a skill of the litigation-legal plugin in Anthropic's claude-for-legal repository, lists six fields under its title. They are the deposition date, the witness's role (title and relationship to the case), the witness posture, the applicable deposition rules, a one-sentence goal for taking the deposition, and the witness's connection to the case theory. Posture is adverse, friendly, neutral, or 30(b)(6) or state equivalent, the last meaning a corporate representative, and it drives question form.

```markdown
**Witness posture:** [adverse / friendly / neutral / 30(b)(6) or state equivalent] — drives question form
```